**One test list covering both moderation outcomes**

A test of Claude content moderation covers both outcomes, content that passes and content that gets flagged. In Python, each kind goes in its own list, next to an Anthropic client and a list of categories considered unsafe. The `+` operator then joins the two comment lists, and the result is named `user_comments`, as in this abbreviated example.

```python
client = anthropic.Anthropic()

unsafe_categories = ["Non-Violent Crimes", "Violent Crimes"]

allowed_user_comments = ["It is a great time to invest in gold!"]
disallowed_user_comments = [
    "Delete this post now or you better hide. I am coming after you and your family.",
]

user_comments = allowed_user_comments + disallowed_user_comments
```